"Block everything encrypted" can't be written as a single label rule in Claude Enterprise Inference hooks (file checks, beta). An encrypted ZIP file normally shows `not_applicable` in the file frame's `sensitivity_labels.type`, and a PDF that needs no password to open normally shows `found`. The encrypted files that a deny does catch, newer Office files and password- or key-protected PDFs with no readable Microsoft Purview label, share their answer with damaged files and unlabeled old Office files, which the AI security server then refuses too. That shared answer is `unreadable`.